**Design note: scoping access for Claude Code GitHub Actions on each cloud**

When the Claude Code GitHub Action runs inference through a cloud provider, the cloud trusts the OpenID Connect (OIDC) tokens that GitHub issues to the workflow. Each provider's setup settles two things: which repository's tokens are accepted, and what the resulting identity may do.

**Amazon Bedrock.** A GitHub OIDC identity provider uses the URL `https://token.actions.githubusercontent.com` and the audience `sts.amazonaws.com`. An IAM role trusted by that provider as a web identity is limited to one repository by a subject condition such as `repo:your-org/your-repo:*`. Its scoped invocation policy grants `bedrock:InvokeModel`, `bedrock:InvokeModelWithResponseStream`, `bedrock:ListInferenceProfiles`, `bedrock:GetInferenceProfile`, and two `aws-marketplace` subscription actions. The role's ARN becomes a repository secret.

**Google Cloud's Agent Platform.** A Workload Identity Pool holds a GitHub OIDC provider with the issuer `https://token.actions.githubusercontent.com`, and an attribute condition confines the pool to your repository. The pool impersonates a dedicated service account whose custom role has only `aiplatform.endpoints.predict`. The repository stores the provider's full resource name and the service account's email address as secrets.

**Microsoft Foundry.** A Microsoft Entra application, or a user-assigned managed identity in its place, carries a federated identity credential that trusts tokens GitHub issues to your repository. It holds the `Foundry User` role on the Foundry resource. The client ID, tenant ID, and subscription ID are the three secrets.